A higher quality score does not settle how much a Claude-powered app spends or how fast it responds. If a developer ran `/claude-api hillclimb` toward a goal other than cost or latency and still cares about the bill or the wait, the eval built for that run stays useful as a quality check. Two workflows use it that way: `/claude-api latency-optimize` when speed is the remaining concern, and `/claude-api cost-optimize` when spend is.